**What deliverables should I expect from the compliance skill in Anthropic's Operations plugin?**

The compliance-tracking skill instructs Claude to produce four kinds of output: compliance status dashboards, gap analyses, audit prep checklists and evidence collection plans. The instruction in `operations/skills/compliance-tracking/SKILL.md` reads: "Produce compliance status dashboards, gap analyses, audit prep checklists, and evidence collection plans." A gap analysis, as the skill defines it, compares requirements with the current state and includes a prioritized remediation plan and a timeline to compliance. The skill is part of the anthropics/knowledge-work-plugins repository on GitHub.